**The five effort levels of Claude Fable 5.1**

Effort on Claude Fable 5.1 comes in five levels: `low`, `medium`, `high`, `xhigh`, and `max`. It is the main control for trading intelligence against latency and cost. `high` is the default and the recommended starting point. From that baseline, run the other four levels against your own evals, meaning the test cases that represent your workload, and let those results decide which level the application uses.